A travel-booking company learns that one of its organization Owners typed a claude.ai password into a fake login page. The company's fare-lookup MCP servers sit behind a research preview MCP tunnel in Claude Enterprise whose page shows a **Beta token**, and the team wants to know what to shut off first.

For a research preview tunnel whose page shows a Beta token or says "Use connect tokens for this tunnel," the first action is the same whether a Tunnels API key, a cluster, a host, or an Owner's account could be exposed. An Owner (Owner or Primary Owner) opens the **Tunnels** page at **Organization settings > Tunnels**, selects **Manage keys** under **Tunnels API**, and revokes each active key.

That means every active key, even though the incident here involved an account. The follow-up then depends on what was exposed; an Owner's account calls for the compromised MCP tunnel response.